**Watching a Managed Agents session work in the browser**

A developer who wants to see an agent's tool calls and messages arrive in real time does not need to parse the event stream. Each Claude Managed Agents session can be followed in the Anthropic Console as soon as it is created. Build the link from the API key's workspace and the new session's ID, then print it right away: `https://platform.claude.com/workspaces/{workspace}/agents/sessions/{session_id}`. The page behind that link is the session's live trace view.